To get a Claude side panel that remains on screen while you browse, you click the Claude icon in the Chrome toolbar. That icon comes from an extension listed in the Chrome Web Store. In Google Chrome, choose "Add to Chrome," enter your Claude account credentials at the prompt, and pin it with the puzzle piece icon followed by the thumbtack beside "Claude." Finish by granting the required permissions so Claude can interact with your browser. The extension is Claude in Chrome; it needs a paid plan and is unsupported on mobile devices and other Chromium-based browsers.